Where a private equity deal's returns come from can be shown as a waterfall: what EBITDA growth contributes, what expansion or contraction of the multiple contributes, what debt paydown contributes, and the drag from fees and expenses. Alongside it goes a table of entry enterprise value (EV), equity invested, exit EBITDA, exit EV, net debt at exit, exit equity value, multiple on invested capital (MOIC), internal rate of return (IRR) and cash-on-cash. Together these make up the base case step that Claude carries out under the returns-analysis skill in Anthropic's anthropics/financial-services repository.